Running one Claude Managed Agents session without the agent's MCP servers can take two changes in the same create request. An agent's tool list may hold `mcp_toolset` entries that refer to its servers, and removing the servers while such an entry remains produces a 400 error. So the request supplies a full `tools` list without those entries, then sets `mcp_servers` to `null` or `[]`. Both fields belong in the `agent_with_overrides` object passed as `agent`.